**The two Trusted Devices requirements**

Trusted Devices, once on, sets two conditions for interacting with a Claude Code Remote Control session, and both must be met. The first is an enrolled device: each browser, phone, or desktop app a member uses for Remote Control enrolls its own credential. The second is a recent sign-in, no more than 18 hours old. The age limit has one exception: claude.ai can accept a device-bound sign-in, where a browser such as Chrome ties the sign-in to a key stored on the computer.